The `maxProseWidth` setting in Claude Code v2.1.282 or later takes a count of terminal columns that limits the width of prose in Claude's responses. The value must be a whole number, and the minimum is `40`. Claude Code ignores any other value. By default the key is unset, and prose wraps at the edge of the terminal.

```json
{
  "maxProseWidth": 80
}
```